For model calls to reach the Claude API, the server in a self-hosted Claude Managed Agents Compose stack must not inherit the shell settings meant for the `ant` CLI. Those settings aim requests at the local server, and a server started with them would call itself. The leak happens when you bring the stack up from a shell that has exported `ANTHROPIC_BASE_URL` and `ANTHROPIC_API_KEY`, because Compose forwards them. Use two terminals to prevent it: one with the exports for `ant`, and one without them for `docker compose up` and the other `docker compose` commands.